When a study command's output feels off after a fast setup, the usual cause is a default that needs tuning. Case-brief format, flashcard style and outlining conventions all start on sensible defaults, because the short interview covers only identity, subjects of study and, where it applies, bar jurisdiction, with `[DEFAULT]` marking the rest of the config. Claude is told to explain this to the student at the end of the quick start path in the cold-start-interview skill of Anthropic's claude-for-legal law-student plugin.